**Test plan for a Claude Academy enrollment importer**

The Python importer under test reads enrollments (one member's record in one Claude Academy course) from the Admin API and, after its first run, filters with `updated_at_gte`. The endpoint needs a `read:academy` Enterprise Admin API key and a Claude Enterprise organization without HIPAA readiness enabled. Each case uses fixture data.

**Case 1: the same record twice.** Feed `acen_01HXYZABCDEFGH` in two consecutive runs with identical content. Expect one stored record. The filter may hand back enrollments that didn't change, and the `id` is stable, so it is the matching key.

**Case 2: a record that changes.** Feed the same `id` with a new status. Expect the earlier record to be updated.

**Case 3: an unfamiliar actor.** Supply an enrollment whose `actor.type` isn't `user_actor`. Expect the importer to leave `user_id` and `email_address` unread. Anthropic can add actor types, which is why this guard exists:

```python
if enrollment.actor.type == "user_actor":
    print(enrollment.actor.user_id, enrollment.actor.email_address)
```

**Case 4: completed, no badge.** Use `status.type` of `completed` with no badge issued. Expect the course to count as completed, since some courses have no badge and badges can be deleted or revoked. `badge_issued_at` answers only the badge question.

**Case 5: silence.** Return nothing for a member who left the organization or deleted their Claude Academy data. The filter never reports such removals, so confirm that the importer doesn't treat filtered runs as proof of current membership. Repeat for a rejoined member, a changed email address and a renamed course, any of which the filter might not return.